Pull requests pile up for two days before anyone on Keiko's QA team at a travel booking company can look at them, and old bugs sometimes return unnoticed until a reviewer stumbles on them. Her developers already use Claude Code at their desks. Keiko wants to know whether other teams run it in the automated checks that follow each code change.

One topic of Anthropic's on-demand webinar "Claude Code Advanced Patterns: Subagents, MCP, and Scaling to Real Codebases" is where teams are putting Claude Code in their CI (continuous integration) pipelines. The session covers automated PR review, which concerns pull requests like those in Keiko's queue. It also covers test generation, and the patterns that catch regressions, meaning breakage in things that used to work, before a human sees them. These are presented as uses teams are adopting, for viewers already past their first Claude Code tasks.